**Where the server in an MCP Bundle runs**

An MCP Bundle (`.mcpb`) is a zip archive that packages a local MCP server for Claude Desktop. The server inside runs on the user's own machine and communicates over stdio (standard input/output) transport. Because of where it runs, it can reach local files, locally installed tools, and systems behind the user's firewall. None of this access depends on cloud infrastructure.